**Thinking blocks as a linked chain**

Claude API models with preserved thinking, such as `claude-opus-5-6` and `claude-sonnet-5-6`, apply a prefix check: a thinking block is valid only while the content before it is unchanged, and a request that fails can get a 400 error. Every block also records which thinking block it was produced after, so the blocks form a chain.

Consider four blocks, T1 to T4, each in its own assistant turn.

| Blocks sent | Result |
|---|---|
| T3, T4 (oldest omitted) | Allowed |
| T1, T2 (newest omitted) | Allowed |
| None | Allowed |
| T1, T3, T4 | The gap invalidates the blocks after it |

The allowed rows still have a cost, because Claude no longer has the omitted reasoning. An omission is also permanent: a block that has been left out stays out.

Two rules refine the table. Thinking blocks that sit side by side in one turn, with no other block between them, are checked as a group, so they are omitted together or not at all. And while a tool call is open, its turn's thinking goes back to the API so that Claude completes the round with its reasoning.

Gaps can be accidental. A block with `"thinking": ""` is complete, since its `signature` carries the encrypted reasoning. A filter that discards some empty-looking blocks produces the last row of the table, and a filter that discards all of them throws that reasoning away.

Trimming messages is different from omitting thinking, because it changes the history itself. When application code summarizes or cuts older turns, it must strip the thinking from the surviving turns or send `"drop_block"`. Every further cut invalidates the survivors' thinking again, so cuts should be rare and large. For old tool results, context editing is the feature to use.